**Seeing which automated accounts a workspace holds, and attaching another**

Priya runs the platform team at a logistics startup. She keeps a spreadsheet of which automated, non-human accounts belong to which workspace in her Anthropic organization, and it drifts out of date whenever a new pipeline launches.

The Anthropic TypeScript SDK handles this through `client.organization.workspaces.serviceAccounts`. Its `list` method sends GET /v1/organizations/workspaces/{workspace_id}/service_accounts and returns a `ServiceAccountWorkspaceMembersPageCursor`, so the live list can replace her spreadsheet. Its `add` method sends POST to that same path and returns a `ServiceAccountWorkspaceMember`. For both methods, the workspace ID is the first argument and a params object comes second.

```ts
// client is the Anthropic SDK client; listParams and addParams hold request parameters
const page = await client.organization.workspaces.serviceAccounts.list(workspaceID, { ...listParams });
const member = await client.organization.workspaces.serviceAccounts.add(workspaceID, { ...addParams });
```